For cross-channel ads reporting, KPI normalization, pacing, diagnosis of creatives and conversions, attribution and optimization recommendations, the Claude marketplace lists a set of 18 read-only skills. They come packaged as one plugin, filed under the Marketing and Finances categories. Automations.app made it, and its full listing name is Ads Reporting & Optimization - Automations.app.